A data engineer setting up the Claude desktop app on Ubuntu ran `apt update` and got `NO_PUBKEY BAA929FF1A7ECACE`. She had pasted a block of setup commands quickly and hadn't looked at the output of each.

That error means the signing key for Anthropic's apt repository, the install source for the Linux app (beta), is missing or wrong. The failure surfaces at `apt update`, later than the step that caused it. The key is downloaded with:

```bash
sudo curl -fsSLo /usr/share/keyrings/claude-desktop-archive-keyring.asc https://downloads.claude.ai/claude-desktop/key.asc
```

Silence is the good outcome: the command prints nothing when it succeeds, and it prints a `curl:` error when it fails. She runs it again, watches for such an error, and then confirms with `gpg --show-keys` that the file is Anthropic's key before continuing with the repository setup.